**Q: Say Claude is running the Claude Cookbooks `model-check` command and hits an older model it can't place. Where is it supposed to look to decide how serious the problem is?**

Claude is directed to the model-deprecations page:

https://platform.claude.com/docs/en/about-claude/model-deprecations.md

The `model-check` command in anthropics/claude-cookbooks sorts older Claude models into two buckets. A superseded model is still served but has a newer model in the same family. A retired or deprecated model is one that this page lists as Retired or Deprecated. When Claude is unsure which bucket a model is in, the command tells it to check that page. The answer changes the feedback, since retired or deprecated references are flagged as must-fix, while superseded ones normally get a recommendation to update.